**Support reply: "The file exists, so why does my download return 404?"**

Thanks for sending the details. You mentioned that the key works, the file is there, and the download only fails when your code runs in a `limited` cloud sandbox. That pattern matches the Claude API restrictions on sandboxes with restricted network access. They are part of Claude Managed Agents, which is in beta under the header `managed-agents-2026-04-01`, and they can turn a call away even when its key is perfectly valid.

File uploads and downloads are the awkward case. Among the restriction errors, theirs is the one whose message gives no reason: you get a 404 that reads just like a missing file. So before searching for a lost upload, find out which organization owns the API key that the sandbox code uses. If the owner is another organization, run the file call from outside the sandbox.

You may have seen clearer errors from other parts of your code. With a key from another organization, vault and vault credential requests return a 403 that mentions the organization, and so do memory store, memory and memory version requests. If those appear in your logs next to the 404, the key's ownership is a strong place to look first.

One caution, since you asked about it. Some restriction messages finish by proposing a sandbox with full or unrestricted network access. Please don't follow that by enabling `unrestricted` networking, because everything in the sandbox would then be able to leave it. Relocating the calls is the intended fix.